Old reasoning that lingers in a Claude API conversation keeps adding input tokens to later requests. A developer who can do without it may take those earlier-turn thinking blocks out of the context by using thinking block clearing. Before doing so, weigh the side effects. Claude loses access to what it reasoned in those blocks, and an application using prompt caching gets a cache miss from the earliest cleared block onward.